Four tool names ending in `_partner` cover partner administration in nCino Mortgage from Claude. Two are named for creating and getting a partner, `ncino_mortgage_create_partner` and `ncino_mortgage_get_partner`. The other two form a disable and enable pair, `ncino_mortgage_disable_partner` and `ncino_mortgage_enable_partner`. They are among the tools shown on the claude.com marketplace page for nCino Mortgage Admin MCP, a plugin aimed at administrators.